**What does the final summary from plan-payroll look like?**

Step 4 of the plan-payroll skill in Anthropic's Small Business plugin is one recap in a fixed order. It opens with the cash verdict, then covers which reminders were sent and to whom, then the projected position if those reminders convert. Last comes the staged run: headcount, total hours, total gross, cash leaving the account, pay date and any flags left open. The skill's example has owner Ray Okonkwo seeing cash short USD 4,200 on the 15th, three reminders sent covering USD 6,800 with two likely inside the window, and a run staged for 9 people at USD 18,340 with one missing punch still open on Marcus.